Compaction and `/reload-skills` both changed how they deliver skills to Claude in Claude Code 2.1.304 (October 19, 2026). Compaction, which condenses a conversation into a summary, was changed to send Claude the skill list again once it finishes. The `/reload-skills` command was narrowed so that it sends only the skills that are new or have changed.